Nadia's ticketing agent has several tools marked `strict: true`, and her requests limit Claude to one tool call per response. She now wants Claude to write a script that performs the lookups, so that long results stay out of its input tokens.

That feature is programmatic tool calling in the Claude Messages API, where the code execution tool runs Claude's script in a container. She should check her tools before switching, because three limits applied as of October 2026:

- Tools marked `strict: true` aren't supported.
- `disable_parallel_tool_use`, the `tool_choice` setting that limits Claude to one tool call in each response, isn't supported.
- `tool_choice` can't force Claude to call a tool from the script.

Her current setup hits the first two limits. The model needs a check as well, since Claude Haiku 4.5 doesn't support programmatic tool calling.